An operations lead at a travel company sees Claude usage on the AWS bill and tells a colleague that AWS's terms must therefore cover what employees type into the desktop app. The colleague isn't sure and checks the configured provider.

The company runs Claude Desktop on third-party (3P) mode, which routes model inference through a provider that the customer configures, and the provider here is Claude Platform on AWS. With that choice, billing and conversation terms come from different companies. AWS bills the usage, but the conversations are sent to Anthropic and governed by Anthropic's Commercial Terms of Service (https://www.anthropic.com/legal/commercial-terms). The lead was thinking of Amazon Bedrock, a separate provider option where Bedrock governs data handling at the inference endpoint. For Claude Platform on AWS, the AWS invoice doesn't show which terms apply to conversations.